Bank transactions, bills, invoices, aged receivables, P&L and the organisation record, along with visible bill and invoice attachments, are what Anthropic's Small Business plugin can read through Xero, per its connector map. A skill may instead ask the owner for a cash balance, a payee detail or a customer's email address, or take it from elsewhere and disclose that. This happens with the ledger connector limited to P&L, receivable and payable balances, sales totals and payment terms: MYOB.